`/v1/tunnels` on the Claude API is the path that new integrations should use to manage MCP tunnels. Requests to it carry this beta header:

```
anthropic-beta: mcp-tunnels-2026-06-22
```

They also need a WIF token that carries the `workspace:manage_tunnels` scope. The path supersedes deprecated Admin API endpoints such as Archive Tunnel, `POST /v1/organizations/tunnels/{tunnel_id}/archive`, which will be removed after a migration window. The older `mcp-tunnels-2026-05-19` header and `org:manage_tunnels` scope belong to existing integrations only.